**Worked example: tracing a citation back to a transcript turn**

A team sends a meeting transcript to the Claude API with citations enabled. They use a custom content document, the document type whose `source` holds a list of content blocks, and give each speaker turn its own text block:

| Position | Text |
| --- | --- |
| 0 | Ana: The launch moves to May. |
| 1 | Ben: Marketing needs two more weeks. |
| 2 | Ana: Agreed. |

The Claude API does not split these blocks any further. Every turn is one chunk, meaning the smallest unit Claude is able to cite. Suppose the response says the launch was moved and attaches this citation:

```json
{
  "type": "content_block_location",
  "cited_text": "Ana: The launch moves to May.",
  "document_index": 0,
  "document_title": "Planning Meeting",
  "start_block_index": 0,
  "end_block_index": 1
}
```

The type `content_block_location` marks a citation to custom content. `document_index` and `document_title` say which document was used. `document_index` counts from 0, so this is the first document in the request.

The block range needs careful reading. `start_block_index` is 0-indexed, so 0 is Ana's opening turn. `end_block_index` is exclusive, so 1 marks the first block outside the range. The pair 0 and 1 therefore cites one block only, and Ben's turn is not part of it. In Python, the slice `turns[0:1]` over the team's own list selects the same single item.

Finally, `cited_text` holds the exact text being cited. The team can display that quote beside the claim, and it is not counted toward output tokens.